**`in_progress` and `ended`: batch lifecycle values**

`in_progress` and `ended` are the start and finish values of `processing_status`, the field that shows which stage a Message Batch is in. A Message Batch is a group of Messages requests submitted to Claude's Message Batches API for asynchronous processing. A newly created batch reports `in_progress`. The field changes to `ended` only after every request in the batch has finished processing, and at that point the results are ready to be retrieved.